SSO (single sign-on) configuration and domain verification are org-level settings in Claude Enterprise, meaning that they belong to the organization as a whole. When Anthropic renames Standard and Premium seats to Claude Enterprise seats, these two settings are completely unaffected. SCIM provisioning is a separate matter: organizations that use SCIM with group mappings enabled should confirm after the flip that group assignments reference the new seat type.